A custom tool call in Claude Managed Agents (beta) can close before your answer arrives; an interrupt or the server archiving the call's thread are two causes. Sequential handlers are exposed to this: a pending approval delays the remaining calls, and the tool may get executed for a call that is already closed. The server can refuse a result that comes late, so Python code should be ready for `anthropic.BadRequestError`.

```python
def send_result(event, text):
    try:
        client.beta.sessions.events.send(
            session_id,
            events=[{
                "type": "user.custom_tool_result",
                "custom_tool_use_id": event.id,
                "content": [{"type": "text", "text": text}],
            }],
        )
    except anthropic.BadRequestError as error:
        print(error.message)
```